`commands` and `agents` in a Claude Code plugin's `plugin.json` manifest each replace a default scan, `commands/` and `agents/` respectively. `commands` accepts flat `.md` command files, directories of them, or an object mapping each command name to `source` or `content`. `agents` accepts only agent `.md` files, given as a path or array of paths; directories aren't accepted.

```json
{
  "name": "deploy-tools",
  "commands": {
    "status": {
      "source": "./commands/status.md",
      "description": "Show the current deployment status"
    }
  },
  "agents": ["./agents/reviewer.md"]
}
```